**Q: A teammate says that once the same kind of failure shows up three times in the On-Call Kit's `lessons.md`, those entries move out of the log. Is that correct?**

Yes, provided the 3 entries under that tag share the same mechanism. Anthropic's On-Call Kit (anthropics/oncall-kit) calls this rule "Graduation." A second trigger also applies: an entry stops being a story and becomes a procedure, meaning a checklist someone could follow cold.

In either case the material is promoted into that failure class's reference file by PR (pull request), following rule 9 of the kit's `CLAUDE.md`, and the entries are replaced with one pointer line. The promotion itself is recorded as an entry, and the reference file's provenance points back to the log.